The string `"my-tools"` appears twice in the TypeScript agent definition below, and both occurrences refer to the same MCP (Model Context Protocol) server. One labels the server at `https://my-mcp-server.example.com/sse`, and the other selects that server's toolset for the agent. Claude Managed Agents (beta) takes these as two matching entries: an item in `mcp_servers` and an `mcp_toolset` item in `tools`. No credentials are written beside the URL, because a vault is where auth belongs.

```typescript
await client.beta.agents.create({
  name: "MCP Agent",
  model: "claude-opus-5-6",
  mcp_servers: [
    { type: "url", name: "my-tools", url: "https://my-mcp-server.example.com/sse" },
  ],
  tools: [
    { type: "mcp_toolset", mcp_server_name: "my-tools" }, // same name as above
  ],
});
```